**I'm new to this. If I open one of the redesigned Claude Code projects, what am I supposed to do, and what does Claude handle for me?**

Your part is to describe what needs to get done. In the redesigned Claude Code projects, which Anthropic released in beta on September 17, 2026, Claude manages the work from there. It scopes the request, runs parallel threads (several lines of work going at once), reviews what those threads send back, and assembles the result. Anthropic summarized the feature this way: "Describe what needs to get done and Claude manages the work: it scopes, runs parallel threads, reviews, and assembles."